**We locked `web_fetch` to one domain. That means our Managed Agents agent can't talk to other sites, right?**

Not if `bash` is enabled. In Claude Managed Agents (beta), a domain list such as `allowed_domains` on `web_fetch` has no effect on the `bash` tool. `bash` runs any command, including requests to the hosts the sandbox is allowed to reach, so you have to restrict the network too. Set the environment's `networking.type` to `limited` and put only the hosts the agent needs in `allowed_hosts`.

In a `limited` environment, `allowed_hosts` also constrains the web tools. A host you add there so that `web_fetch` can use it becomes reachable by code in the sandbox as well.